Keeping analytics consistent across an organization is one benefit claimed for working with Omni's data in Claude. The reason given is that each workflow a user builds in Claude draws on the same governed data as every other. This claim comes from the Claude marketplace listing for the Omni Analytics plugin, which lets users ask business questions through Omni's semantic model.